**Q: Windows user. I signed in with Anthropic's `ant` CLI under WSL, so I figured my Claude API script would pick that up when launched from the regular Windows side. Right?**

Run the script inside WSL instead. When you sign in with the CLI inside Windows Subsystem for Linux (WSL), your code has to run there too so that it finds the sign-in.

Your installation approach is fine: on Windows, you can install `ant` inside WSL with the curl command and then sign in.

```bash
curl -fsSL https://platform.claude.com/install/ant.sh | sh
ant auth login
```

After that, launch your code from within WSL as well.